Retiring a service credential from Python code works only when the credential's `read_only` value isn't `true`; read-only ones are removed in claude.ai. For the rest, a script permanently removes the entry from its Claude Tag Bundle, the holder of secrets that Claude uses from Slack, and can print the removed ID from the result. The example uses the Anthropic Python SDK's `delete` method in the Claude Tag API (beta; Claude Enterprise organizations only).

```python
import anthropic

client = anthropic.Anthropic()

credential_id = "apc_01SvpyRQK3nN6eH9uhRA7n1q"
bundle_id = "capp_011CZkZjLP1cWxj5EtMmdgbq"

deleted = client.beta.organization.claude_tag.bundles.credentials.delete(
    credential_id,
    bundle_id=bundle_id,
)

print(deleted.bundle_credential_id)
```